# Choosing between the raw Messages API and the Claude Agent SDK

Anything in Anthropic's Agent SDK workshop, which teaches the SDK's Python API, could also be built directly on the Messages API. The choice therefore depends on how much of the agent machinery you want to write yourself. Four questions help.

**Do you want to own the agentic loop?** The agentic loop is the cycle that continues for as long as the model keeps requesting tools. On the raw API you write it, typically as `while stop_reason == "tool_use"`. The Agent SDK runs it for you, and your code subscribes to a message stream. Session management, retry and streaming are included too.

**How do you want to describe tools?** The raw API means writing JSON Schema by hand. In the SDK, you use the `@tool` decorator and Python types.

**Will the agent delegate work?** Sub-agents are workers that a main agent starts on demand. The SDK treats them as a primitive, through the `Task` tool and the `AgentDefinition` pattern. Neither exists in the raw Messages API, so there you would build an equivalent yourself.

**Do you need code to run at fixed points?** The SDK's lifecycle hooks, including `PreToolUse`, `PostToolUse` and `UserPromptSubmit`, fire automatically. Without the SDK, you would intercept those moments manually.

| Need | Raw Messages API | Agent SDK |
|---|---|---|
| Loop | Written by you | Provided |
| Tool definition | Hand-written JSON Schema | `@tool` plus Python types |
| Sub-agents | Build your own | `Task`, `AgentDefinition` |
| Lifecycle events | Manual interception | Automatic hooks |

The workshop puts the saving at about 50% fewer lines of code for equivalent behavior, and it offers that figure as a rough estimate.